**Q: My Claude Code prompt says `Claude Code will automatically block this request`. How long do I have, and can I stop the clock while I think?**

You have two minutes to answer. The message can appear in auto mode, where a classifier model reviews actions for you, after the classifier blocks three times in a row and Claude Code turns to you for approval.

To get more time, press the Up or Down arrow key, which keeps the prompt waiting. Should the two minutes run out first, Claude Code blocks the action and Claude keeps working. You can then approve the action on the **Recently blocked** tab in `/permissions` so that Claude can retry it.